**I just cloned a stranger's repo. Running `claude -p` there should be harmless since I never marked the folder as trusted, correct?**

That assumption is wrong. When you leave out `--bare`, a non-interactive `claude -p` run executes the hooks defined in the project's `.claude/settings.json` and connects the MCP servers listed in its `.mcp.json`. Claude Code does this even in a folder you have never trusted.

Nothing warns you first. The workspace trust dialog doesn't appear, and you aren't asked to approve each server.

Adding `--bare` changes this behavior: hooks don't run in bare mode, and the only MCP servers that connect are those you supply on the command line, for example with `--mcp-config`. Bare mode still reads settings files and their permission rules.